**Q: What does a fully filled-in srt settings file look like? I'd like to see the overall shape before writing mine.**

The complete example in the Anthropic Sandbox Runtime (srt) README has three objects and four top-level booleans. The `network` object holds `allowedDomains`, `deniedDomains`, `allowUnixSockets` and `allowLocalBinding`. The `filesystem` object holds `denyRead`, `allowRead`, `allowWrite` and `denyWrite`. The third, `ignoreViolations`, maps command patterns such as `*` or `git push` to lists of paths:

```json
"ignoreViolations": {
  "*": ["/usr/bin", "/System"],
  "git push": ["/usr/bin/nc"],
  "npm": ["/private/tmp"]
}
```

The booleans are `enableWeakerNestedSandbox`, `allowNestedUserNamespaces`, `enableWeakerNetworkIsolation` and `allowAppleEvents`, and the example sets all four to false.